Checkly MCP, Checkly's official MCP (Model Context Protocol) server in the Claude marketplace, includes six tools for check results and check performance:

- `get-check-result`
- `list-check-results`
- `list-check-stats`
- `get-check-performance-summary`
- `list-check-result-assets`
- `fetch-check-result-asset`

The first two names refer to results, the next two refer to stats and a performance summary, and the last two refer to the assets of a check result.